**Building a customer/agent demo on Zoom Cobrowse, and now I have a PIN in my backend record plus another one from the SDK. Which goes on screen?**

Use the one from the customer SDK event `pincode_updated`. For customer/agent demos, the zoom-cobrowse-sdk skill in the Zoom plugin (from Anthropic's knowledge-work-plugins repository) says to treat that PIN as the only user-facing PIN, and it flags this as critical. Three rules follow. Display a single, clearly labeled value in the UI, for example "Support PIN". Have the agent join with that same PIN. Do not expose provisional or debug PINs from backend pre-start records to users.